The `managed-agent-cookbooks/model-builder` directory in Anthropic's anthropics/financial-services repository is the Managed Agent cookbook for Model Builder, the version intended for `POST /v1/agents`. It has the same source as the `model-builder` Cowork plugin. The repository ships every agent in these two forms: a Cowork plugin that analysts install, and a Claude Managed Agent template that a platform team deploys.